# Decision guide: plugin hooks after Claude Desktop v7.37095.0

A plugin can ship hooks in its `hooks` folder, and a hook can block an action. Claude Desktop v7.37095.0 (2026-11-24) changed where and how these hooks run. Find your situation below.

**You deploy plugins to Macs.** The release changed how plugin hooks run on macOS in Cowork and Chat, and in the Code tab of third-party (3P) deployments. Some hooks could now block actions that they hadn't blocked before. The advice was to try your plugins' hooks on a single Mac running this version before other computers updated.

**People open SSH sessions from Mac or Linux computers on Bedrock, Vertex AI, Foundry or a gateway.** Most plugins' hooks began running on Mac and Linux hosts as the SSH user, with no guarantee that they run. The change doesn't apply with the Enterprise Admin Console or with a Claude apps gateway that serves `code:` settings.

**You want those SSH hooks stopped in a 3P deployment.** Set `allowManagedHooksOnly` to `true` in Claude Code's managed settings, and choose where:

| Location of the setting | Result |
|---|---|
| The SSH host | Plugin hooks stop on that host. |
| A person's computer | Plugins' `hooks` folders stay off SSH hosts, and those hooks stop on the computer too. |

If the settings file is new, in either place, include `"parentSettingsBehavior": "merge"` so that Desktop's policy is kept.

**An organization plugin and a personal plugin share a name.** In Cowork and Chat on 3P deployments, v7.37095.0 made the app load only the plugin in the system `org-plugins` directory.